A site reliability engineer named Wen is tidying an old Terraform configuration and finds a block for a set of on-call instructions that has been revised many times over the past months. She assumes that removing the block would drop only the newest revision and leave the older ones in place.

That assumption is wrong for the `anthropic_beta_skill` resource of the Anthropic Terraform provider. The resource manages a Claude skill, meaning a directory of files with a `SKILL.md` at its root, and each file change publishes a new version. Destroying the resource deletes every published version of the skill. Replacing it has the same effect, and a replacement happens when the `name` in `SKILL.md` changes together with its directory, or when `display_name` changes. Before Wen removes the block or approves a replacement, she has to be sure that nobody needs any of the versions.